Access to the Messages API, Claude Platform's direct model prompting interface, is offered through the Claude API and through six cloud platform options. Those six are Amazon Bedrock, Amazon Bedrock (bedrock-runtime), Claude Platform on AWS, Claude Models on Google Cloud (Anthropic managed), Claude Models on Google Cloud (Google managed) and Microsoft Foundry. Each of the seven routes has the status Available, and that status covers all models.